**What a shared Claude chat link shows once its creator is removed**

A shared chat URL stops displaying the conversation after the chat's creator is removed from a Claude Team or Enterprise organization. This happens with any shared chat URL for chats that the removed user created. In place of the chat, a remaining member who follows the link gets this text: "Conversation not found. The requested conversation either doesn't exist or you don't have permission to access it."